**Switching a scheduled task between Auto and Manual**

A user who wants a scheduled task in the Claude tab to run in **Auto** instead of **Manual**, or the reverse, makes that choice while creating or editing the task in Claude Desktop on third-party (3P). Two conditions apply. The administrator's `autoModeEnabled` configuration key has to be `true` for this choice between the two permission modes, and running in **Auto** requires a model with support for that mode. The options appear under **Permissions**.